**Q: Buyer-list skill, anthropics/financial-services. What's the workflow?**

A: It has six steps. The buyer-list skill in the Investment Banking plugin of anthropics/financial-services, which builds a universe of potential acquirers for sell-side M&A processes, runs in this order:

1. Understand the target company.
2. Identify strategic buyers.
3. Identify financial sponsors, meaning private-equity and other financial buyers.
4. Prioritize the list into tiers.
5. Map contacts.
6. Produce the output.

Both buyer groups are identified before any tiering happens, and contact mapping comes after tiering because it covers the Tier 1 buyers.